No account team at Anthropic? The Anthropic sales team (https://claude.com/contact-sales) is then the group to contact. Customers who do have an account team ask it for access and for the setup guide. In either conversation, one disclosure comes first: that data retention or data sharing is switched on for a Claude model in any of the customer's projects, where that is so. This is how setup starts for Enterprise Frontier Safeguards (EFS), in beta on Google Cloud's Agent Platform.